Only scores and dollar totals come out of the eval script for an infrastructure-config review bot built on the Claude API. Its author is comparing model tiers and effort levels to cut cost and can usually afford one run of each combination, so the scores are noisy.

The script should also record realized thinking tokens per case, meaning the thinking the model actually produced. That figure does two jobs. Together with output tokens and tool rounds per case, it is telemetry that can be read honestly from a single run, unlike small score differences, which sampling can produce on its own. It is also the test of whether the effort setting does anything for a model family: when a step to higher effort leaves thinking tokens unchanged, the dial is dead there, and higher settings buy the same behavior for more money.